One impact number, meaning a figure about the effect of the nonprofit's work, lacks a source that Claude can find in Claude Academy's tutorial "Plan a year-end campaign with Claude". The operations lead hears about the gap before her appeal is sent, because Claude says so directly. The product in which this happens is Claude Cowork.